Amina maintains the billing service at a small software company. Last month a release went out with one step skipped, and nobody noticed until customers wrote in. She wants a fixed list to walk through before each release so that readiness gets checked and never assumed.

The deploy-checklist skill in the Engineering plugin, part of Anthropic's knowledge-work-plugins repository on GitHub, generates a pre-deployment checklist to verify readiness before shipping. The plugin is designed primarily for Cowork, Anthropic's agentic desktop application, and it also works in Claude Code. Amina installs it with these commands:

```bash
claude plugin marketplace add anthropics/knowledge-work-plugins
claude plugin install engineering@knowledge-work-plugins
```

She then types the slash command with a service or release name as its argument:

```
/deploy-checklist billing-service
```